In a robotics club's chat server, members paste motor control code and a bot forwards it to Claude Fable 5.1 with a fixed question: "Does this program compile without errors?" Now and then the API response carries `stop_reason: "refusal"`, although the code only spins wheels.

The question's wording is a likely contributor. Claude Fable 5.1 runs safety classifiers that can block a request, and compile-check phrasing is one of the situations that make a false positive, a harmless request blocked by mistake, more likely.

Change the bot's template so that it asks about bugs:

```text
Are there any bugs in this program?
```

This one-line edit removes that trigger. False positives can still happen for other reasons, including lesser-known programming languages and base64-encoded data returned by tools, so the bot should keep handling `stop_reason: "refusal"` and tell the member that the request was blocked.